The Webex Suite MCP, the integration in the Webex for Claude marketplace listing, includes these meeting-related tools:

```
webex-list-meetings
webex-get-meeting-status
webex-get-meeting-summary
webex-manage-meeting
webex-list-recordings
webex-list-transcripts
```

The listing describes the meeting features as viewing upcoming and past meetings, checking attendance and status, creating or updating a meeting, getting summaries, and accessing recordings and transcripts from Claude.